A freelance bookkeeper wants Claude to prepare a recurring client summary while he is out of the office. He is unsure how much to spell out. Can he write one short line, or does he have to include every detail the job depends on?

Anthropic's webinar with its partner Andela, "Scheduled tasks: hand Claude the work you repeat every week," takes up this question as its first listed topic. A scheduled task is recurring work that Claude runs on a schedule. The session, set for Dec 22, 2026, covers how these tasks work in two parts: what happens each time a task runs, and why everything a task needs belongs in the user's instructions. For the bookkeeper, that points to writing out whatever the summary requires in the instructions themselves rather than leaving parts unstated.